The server's usual `helm upgrade` command doesn't restart autoscaled servers that were stopped. In self-hosted Claude Managed Agents on Kubernetes, if you autoscale the servers and stop them for an upgrade, a rollback, or a restore, that command leaves them at zero replicas. Starting them takes two runs in a row: one with autoscaling disabled and a fixed replica count, then one that turns autoscaling back on.